**Builder.io**

Builder.io is a visual development platform that uses AI to transform design into production-ready code. It is listed under Creative content in the Powered by Claude directory on claude.com. The platform integrates with Figma, any Git provider and a team's backend through MCP (the Model Context Protocol) and native integrations. Its listing says that, leveraging Anthropic, it helps teams generate and edit UI components.